Pointer, Draw, Highlight and Arrow are the four annotation tools listed in the Cobrowse SDK features reference of the partner-built Zoom plugin for Claude. Annotations are the Zoom Cobrowse SDK feature that lets agents draw and highlight on the shared screen. Pointer highlights the cursor position. Draw is for freehand drawing. Highlight applies a transparent highlight, and Arrow points to elements.